**`description`: four topics, shown with `get_stock_price`**

`description` is the field of a Claude API tool definition that affects tool performance most, and it should be extremely detailed. It needs to say what the tool does, when to use it and when not to, what each parameter means and changes, and which caveats or limitations apply. A strong `get_stock_price` text covers the valid input (a ticker for a publicly traded company on a major US exchange like NYSE or NASDAQ), the output (latest trade price in USD), the occasion (a question about a stock's current or most recent price) and the limit (no other information about the stock or company).